**Memo to a security lead: extending Enterprise Frontier Safeguards to employees**

You asked whether the prompts our engineers and analysts send to Claude can sit under the safeguards we already give our customers. They can. Because we offer Enterprise Frontier Safeguards (EFS) to customers, we may also get EFS for our *internal organization*, meaning a separate organization that holds our staff's own use of Claude. The EFS terms that apply to it are the same ones.

EFS is in beta. We would use it under our agreement with Anthropic, such as the Internal use only terms, the Commercial Terms of Service and the Service Specific Terms.

This route fits us because we serve Claude to customers. A company with no such customers uses the regular EFS setup on Claude Platform. Had our customers' traffic run on another platform, the first task would have been to check EFS availability.

The work has three steps, in this order:

1. Create the internal organization in the Verification Portal, or link one we already have. The link between it and the organization carrying customer traffic is permanent in both cases.
2. If the portal says it copies Legacy zero data retention (Legacy ZDR) to an organization we create, wait until that copy finishes.
3. Set up EFS in a new workspace inside the internal organization.

I need one decision from you, on who holds admin rights. The person who performs step 1 has to be an admin of the customer-traffic organization and of every organization linked to it. The requirement continues afterwards: once the organizations are linked, portal changes are open only to someone who is an admin of all of them.